`client.Organization.Plugins.InstallationSettings.List` in the Anthropic Go SDK lists the installation settings of one organization plugin. It takes the plugin ID as a string and an `anthropic.OrganizationPluginInstallationSettingListParams` query after the context. The request it sends is GET /v1/organizations/plugins/{plugin_id}/installation_settings, and the method returns `*pagination.PageCursor[anthropic.PluginInstallationSetting]` along with an error.

```go
client.Organization.Plugins.InstallationSettings.List(ctx context.Context, pluginID string, query anthropic.OrganizationPluginInstallationSettingListParams) (*pagination.PageCursor[anthropic.PluginInstallationSetting], error)
```